If you keep telling Claude in Claude Code to be briefer, to explain more, or to stick to one answer format, the request can be set once for the session. The same goes for having Claude take on a role besides software engineer. The feature for this is the output style, which governs role, tone, and format across all responses in a session. For shorter replies, pick the built-in style named Concise; for a habit like leading with a diagram, write a custom one.